**The POST body of `/rest/api/3/search/jql`**

The POST body of `/rest/api/3/search/jql`, Jira Cloud's enhanced search by JQL (Jira's issue query language), accepts these keys:

```
{"jql","fields":[...],"maxResults","nextPageToken","expand","properties":[...],"fieldsByKeys","reconcileIssues":[...]}
```

The `jira-api` skill in Anthropic's anthropics/claude-tag-plugins repository attaches three rules. The `jql` must be bounded, meaning that it has at least one filter clause. Because `fields` defaults to `id` only, it should always be passed. Finally, `expand` is a comma-delimited string, not an array.